**Telling Claude which tools exist and what arguments they take**

To make a tool available to Claude, a developer describes it in the same Messages API request that carries the user's message. Anthropic's calendar example supplies an identifier under `name`, an explanation under `description`, and the expected arguments as JSON Schema under `input_schema`. Such definitions are collected in the request's `tools` array, shown here with the Anthropic Python SDK and a reduced schema:

```python
import anthropic

client = anthropic.Anthropic()
response = client.messages.create(
    model="claude-opus-5-6",
    max_tokens=1024,
    tools=[{
        "name": "create_calendar_event",
        "description": "Create a calendar event.",
        "input_schema": {
            "type": "object",
            "properties": {"title": {"type": "string"}},
            "required": ["title"],
        },
    }],
    messages=[{"role": "user", "content": "Create an event titled Sync."}],
)
```